# Help desk notes: "Claude Desktop looks different after the update"

These replies cover layout questions raised by v1.26832.0 (2026-08-06) and v1.28929.0 (2026-08-11). Items marked 3P concern third-party deployments.

**"My chats and Cowork tasks are in one list." (3P)**
That list is Home. Version 1.26832.0 made the merged Chat and Cowork home the default, so the sidebar showed Home, holding chats and tasks together, alongside Code. The "New" button opened one composer that started either a chat or a task.

**"The Code tab has vanished. It used to be grey." (3P)**
Ask whether the administrator has disabled Code. Before v1.28929.0, a disabled Code tab stayed visible and greyed out. That release changed it to be hidden completely.

**"Windows from yesterday opened by themselves."**
This is session-window restore, added in v1.26832.0. Claude Code session windows that were open when the user quit reopened at the app's next launch.

**"There is a new entry in the 'Add to project' menu."**
The entry is "Start a new project", also from v1.26832.0. It opens the create-project dialog.

**"Voice mode stopped when I pressed Esc."**
That is intended. Version 1.26832.0 added Esc as a way to end voice mode in the chat composer.

Check the installed version first when triaging. The hidden Code tab came with v1.28929.0, and the other four behaviors came with v1.26832.0.